Outbound traffic on port 7844, both TCP and UDP, has to reach Cloudflare's IP ranges 198.41.192.0/19 and 2606:4700:a0::/44 for MCP Tunnels (private beta) to connect. A firewall blocking it is one common reason for failure, and an invalid tunnel token is another. A different symptom, a warning about UDP buffer size, concerns QUIC transport tuning and is handled by following the quic-go UDP buffer documentation; its text is `failed to sufficiently increase receive buffer size`. Both that warning and connection errors are checked in the logs of the tunnel agent, cloudflared.